Failures caught before they stop a machine never appear among stoppages, and a good preventive maintenance (PM) programme produces exactly that population. A ranking drawn only from a downtime log would miss them all, because the log describes stoppages, not assets. So when no maintenance history exists, Claude is told to decline the ranking, explain what would be needed, and avoid using the downtime log as a stand-in. The rule comes from bad actor mode in the breakdown-diagnosis skill of the Claude for Manufacturing plugin.